**When money spent on pay-as-you-go Claude usage comes back**

Fraud and a requirement of local law are the two general grounds for a refund of funds prepaid to keep using Claude past a Pro, Max, or Ultra plan's limits. Certain account events also return funds bought directly from Anthropic: an in-place Team upgrade, a move to an organization, a Start fresh closure, or closure at a domain claim deadline. Outside those cases, including on cancellation or account deletion, these purchases, called usage credits, aren't refundable.